Before generating an image or video, or running an edit or enhancement, a user of the Krea plugin for Claude may need to know which model to pick and how to prompt it. That guidance comes from krea-generate. The skill's own description says to use it ahead of all such generation "beyond the simplest one-shot request."